**Worked example: exercising `navigate` offline with `tool_result()`**

A developer has written `MyBrowser`, a driver for the beta toolset `browser_toolset_20260801` in the Anthropic Python SDK, plus a URL policy named `example_policy`. Both had to be written, because the SDK provides only an abstract driver class. The goal is to check address handling with no API request.

A hand-built `BetaToolUseBlock` stands in for the model's call:

```py
from anthropic.types.beta import BetaToolUseBlock
from my_browser import MyBrowser, example_policy

with MyBrowser(backend, url_policy=example_policy(["example.com", "iana.org"])) as browser:
    for address in ["example.com", "back", "javascript:void(0)"]:
        result = browser.tool_result(BetaToolUseBlock(
            type="tool_use", id="toolu_1", toolset_name="browser",
            name="navigate", input={"url": address},
        ))
        print(address, result.get("is_error"))
```

`tool_result()` runs the checks that precede the driver: `url_policy` for `navigate`, `file_policy` for `file_upload`, then `confirm` for any member. The test therefore covers those checks as well as the driver.

The three addresses probe three rules. `navigate` gets `input.url` unmodified, so `example.com` arrives with no scheme and the driver should add `https://`. The word `back`, like `forward` and `reload`, is a valid value. The `javascript:` address should be refused, as should `view-source:`, `data:`, `file:` and any other scheme the driver isn't meant to open. Driver and policy need to read an address the same way.

A refusal or failure shows up as an `is_error` result. The same method answers real calls when the driver is passed in the `tools` of `client.beta.messages.create()` without the tool runner. In that loop, an `is_error` result means the turn's remaining browser actions must not run, and each skipped `tool_use` still gets its own `is_error` result, such as "Not executed: an earlier action in this turn failed."